JSON outputs (`output_config.format`), the structured outputs feature that sets the format of Claude's response, follow a three-part pattern in the Claude TypeScript SDK. Declare the fields with `z.object()`, call `client.messages.parse()` with the schema wrapped in `zodOutputFormat()`, and read `parsed_output`. This request uses `claude-opus-5-6` to pull four fields from a sales email.

```typescript
const ContactInfoSchema = z.object({
  name: z.string(),
  email: z.string(),
  plan_interest: z.string(),
  demo_requested: z.boolean()
});

const response = await client.messages.parse({
  model: "claude-opus-5-6",
  max_tokens: 1024,
  messages: [
    {
      role: "user",
      content: "Extract the key information: John Smith (john@example.com) wants an Enterprise plan demo."
    }
  ],
  output_config: { format: zodOutputFormat(ContactInfoSchema) }
});

console.log(response.parsed_output);
```